A backend developer named Tomás has just put his remote Model Context Protocol (MCP) server behind a login. The first connection from his test tool is refused with `401`, and he wonders how a client is supposed to find out where to sign in.

In the MCP Inspector, that refusal is the first step of the OAuth flow. The Inspector connects to the server URL and the server answers `401`. When the response carries a `WWW-Authenticate` header, the header points at the protected-resource metadata URL (`resource_metadata`) and, optionally, names the scopes (permissions) that the request requires. Next comes discovery: the Inspector fetches the server's protected-resource metadata and authorization-server metadata to learn the endpoints and the supported grants. Tomás can therefore check his `401` response for that header and confirm that both kinds of metadata can be fetched.